# Authenticating a request for Claude Code plugin analytics

Before an Enterprise-plan administrator can pull per-plugin install and invocation counts from Anthropic's Analytics API, they need suitable credentials, and a Primary Owner is the person who creates them. Requests to the endpoint below are authenticated with an API key, and the permission that key has to carry is the `read:analytics` scope.

```text
GET /v1/organizations/analytics/plugins
```